**Plan mode and session titles in Claude Code**

Accepting a plan in Claude Code's plan mode gives the session a generated title based on that plan, unless the user has already named the session. The plan-based title replaces the generated title that Claude Code wrote earlier from the first prompt. Either title can be passed to `claude --resume` or `/resume`, and Claude Code resolves it in the same way as a name that the user set.